Picture a project that uses Claude Managed Agents (beta) on the Claude API, written on a developer's own machine and later run in a CI pipeline. During local development, the recommended route is a sign-in through Anthropic's CLI, `ant`. For the CI run, and likewise for a server that has an identity provider, the method to use instead is Workload Identity Federation.